`read:org_audit` leaves out the Spend Limits API and the analytics APIs, even though it spans several other APIs on an Enterprise Admin API key. Those two areas are governed by separate scopes: `read:spend_limits` reads each member's spend limit and increase requests, and `read:analytics` reads engagement, adoption, cost, and usage reports. Because a key may hold scopes from multiple APIs, either can be selected next to `read:org_audit`.